**A local test interface for MCP Apps at `http://localhost:8080`**

Developers who want to see an MCP App (an interactive UI for a Model Context Protocol server) render during development can use a test interface served at `http://localhost:8080`. It comes up after `npm start` is run from `ext-apps/examples/basic-host/`, once the repository is cloned and dependencies are installed. This test host is named basic-host and is part of `modelcontextprotocol/ext-apps`. The path uses forward slashes on macOS/Linux, and the Windows PowerShell steps are:

```powershell
git clone https://github.com/modelcontextprotocol/ext-apps.git
cd ext-apps\examples\basic-host
npm install
npm start
```